**The Claude Tag API refuses to edit one of our Bundles. Who do I send the ticket to? Is our channel manager enough?**

Maybe not. Some Bundles' contents (instructions, repositories, plugins, credentials, and domain entries) can be changed only in claude.ai, outside the Claude Tag API, which is in beta for Claude Enterprise organizations. Channel managers can make only limited changes there, and only to some Bundles. On-call members have the same kind of limited reach.

Organization owners and Claude Tag admins are the people who create, edit, and delete Bundles, so route the ticket to one of them. If the request is to delete a Bundle that a channel rule applies to channels by name, it has to go to an organization owner.